# Walkthrough: an async tool call in an Inference hooks transcript

Async tools let an application answer a tool call at once and send the tool's output after the conversation has moved on. This illustrative `messages` excerpt shows how that can look to the AI security server used with Inference hooks, a feature for Claude Enterprise organizations only.

```json
[
  {"role": "assistant", "content": [
    {"type": "tool_use", "id": "call_1", "tool_name": "run_tests", "input": {"suite": "all"}}
  ]},
  {"role": "user", "content": [
    {"type": "tool_result", "tool_use_id": "call_1", "tool_name": "run_tests",
     "content": "Started.", "is_error": false}
  ]},
  {"role": "assistant", "content": [
    {"type": "text", "text": "The tests are running."}
  ]},
  {"role": "user", "content": [
    {"type": "tool_result", "tool_use_id": "call_1", "tool_name": "run_tests",
     "content": "FAILED test_login", "is_error": false}
  ]}
]
```

**One call, two results.** The quick answer and the late output are both `tool_result` blocks with `tool_use_id` `call_1`. A map that stores one result per ID would lose one of them.

**Results under `user`.** The role placement follows the public Messages API content model. Roles alternate here, but that isn't guaranteed, because a turn whose blocks are all excluded is left out.

**Added text.** The excerpt omits it, but the API can add short text for Claude, such as a header in a result or a prefix on each line of late output. A pattern like `^FAILED` can then miss, as can one spanning lines. Searching for `FAILED` inside the line is safer.

**Block types.** Three of the four documented types appear: `text`, `tool_use`, and `tool_result`. The fourth is `attachment`, with `file_name`, `media_type`, `size_bytes`, and `text`. The `tool_use` block lacks `tool_info` because only tool call frames carry it.